Nothing has to be turned on, tuned or passed in a request to get prompt caching when a Claude Managed Agents (beta) agent asks a second model for strategic advice. The platform handles caching for that side of the exchange by itself. The second model is the advisor, which a session's primary thread consults mid-turn, and the exchange is called a consultation. A developer who enables `advisor` in the agent's `multiagent` block supplies only a `type` and a `model`, with no caching option among them. The advisor feature is not offered on Amazon Bedrock.